**Q: Some accounts in my Common Room watchlist show job postings and articles, while others only say "hiring in the window." What decides that?**

Lead score rank decides it. The watchlist skill queries Organizations with a nested `"JobOpening"` group (`jobOpeningFirstSeen` in the window) or `"NewsItem"` group (`newsPublishedAt` in the window), sorted by lead score. It avoids `recentJobOpenings`, which carries full job descriptions, and avoids `recentNews` across many accounts, at about 5KB per account.

Only the top 10 accounts get JobOpening or NewsItem detail queries, filtered by `organizationId`, limited to 5 results, and sorted newest first by `firstSeenAt` or `publishedAt`. The rest are listed by name as "hiring in the window" or "in the news in the window", with a count of those not read in detail.